**Lecture notes: two ways to force a Claude tool call, and where forcing ends**

Suppose a travel app gives Claude two tools, `search_flights` and `search_hotels`. The Claude API's `tool_choice` parameter has two values that make a call compulsory, and they differ in who selects the tool.

```json
{"type": "any"}
```

Here Claude has to call at least one tool, but flights or hotels is its own pick.

```json
{"type": "tool", "name": "search_hotels"}
```

Here the developer has picked, and Claude must use `search_hotels`.

**Support is a property of the model.** Both objects are valid on Claude Fable 5 and Claude Opus 5. Change nothing except the model, moving to Claude Fable 5.1 or Claude Opus 5.5, and the request fails with HTTP 400 and the message `tool_choice: type "tool" and "any" are not supported for this model.` The rejecting models are:

- Claude Fable 5.1 and 5.2
- Claude Mythos 5.1 and 5.2
- Claude Opus 5.5 and 5.6
- Claude Sonnet 5.5 and 5.6

**Ask what the forced call was for.** The travel app might also have a `record_itinerary` tool that nothing ever executes; it was forced only so that the itinerary came back as JSON. That need is met by structured outputs. On Claude Sonnet 5.6, for example, set `output_config.format` and retire the tool.

The hotel search is different, because the app really runs it. On a rejecting model, send `{"type": "auto"}`, tell Claude in the prompt to use `search_hotels`, and repeat the request if the response contains no call.